**I've been doing bug bounties for years, and I see Anthropic's model safety program is on HackerOne. What's the payout for a working Claude jailbreak?**

There isn't one through that program. Anthropic's Model Safety Disclosure Program is hosted on HackerOne, but it is a disclosure program and not a bug bounty, and it does not offer monetary rewards.

A jailbreak is still something Anthropic asks you to report there, as are prompt injections and harmful outputs from Claude, such as content that could meaningfully assist cyber, biological or chemical threats. If you decide to submit, review the program policy beforehand for scope, reporting guidelines and what the report should include.